**Describing documents in plain language: the `xlsx` and `pptx` skills**

Claude Skills, a beta feature of the Messages API, include Anthropic-managed skills for office documents. Two of them are `xlsx` for Excel workbooks and `pptx` for PowerPoint presentations. The Claude Cookbook tutorial "Introduction to Claude Skills" (October 14, 2025), written for the Python SDK with `claude-sonnet-4-6` as the default model, shows the division of labor: the person says what the document should contain, and the skill deals with the complexity of the format.

For that reason a single sentence can be enough. "Create a quarterly sales report Excel file with revenue data and a chart" works as an Excel request, and "Create an executive summary presentation with 3 slides about Q3 results" works for PowerPoint. Someone who wants tighter control over the outcome spells out requirements instead, such as categories, formulas and formatting.

The tutorial's budget request illustrates the detailed style. In ordinary words it asks for formulas totaling income and expenses, a net savings formula (income minus expenses), properly formatted currency, professional headers, and a column chart comparing income with expenses. No cell syntax appears in the prompt, as the `xlsx` skill takes care of Excel's formulas and formatting.

Slides follow the same pattern. The prompt lists each slide's title, subtitle and chart data: a title slide reading "Q3 2025 Results" with the subtitle "Acme Corporation", then a "Quarterly Revenue" slide charting Q1 at $12M, Q2 at $13M and Q3 at $14M as columns. That deck is intentionally held to 2 slides and 1 chart so that it generates faster.

A generated file starts out in Claude's code execution environment. The application then takes its `file_id` from the response and downloads it through the Files API.